**Specification: a Security posture dashboard with one tile per organization**

*Purpose.* The dashboard shows current Security posture results, meaning how each organization's Claude settings compare with Anthropic's recommended controls, for every organization under one parent organization.

*Data access.* Each tile is filled by its own call to the Compliance API's Security posture results endpoint, since a call covers exactly one organization. The service uses a Compliance Access Key holding `read:compliance_org_data` or `read:org_audit`.

*Rows.* A tile lists the controls in the response, keyed by `id`, labeled with `display_name`, and grouped by `rating` into `passed`, `failed`, `not_attested` and `descriptive`. A footnote states that the endpoint leaves out some controls and some attestations, so counts can differ from the Security posture page in claude.ai.

*Help text for ratings.* An attestation is a person's recorded statement about a control. The tooltip explains what a control shows when none is in effect:

- A manual control, which only a person can assess, is `not_attested`.
- An automatic control takes the result of its check against the recommended value.

*Handling 404.* The tile reads "No results available" and shows no counts. It must not name a cause, because the status has several. One is that the organization's Security posture page has been turned off, which lasts until the page is turned on. The service does not retry with the parent organization's key, because that key gets the same 404. Some organizations also return 404 with the page never turned off and all three availability conditions satisfied: Claude Enterprise, Security posture available, and the Compliance API enabled on the parent organization.